Clicking "newest first" on page three of an agritech company's Claude Code transcript viewer produces an error. The front end keeps its paging token and simply flips the sort direction.

That token is a page cursor from the Compliance API's local session messages endpoint, which Claude Enterprise organizations use for sessions on users' machines. A cursor is bound to the session and the sort order it was issued under. Sent with a different session or a different `order`, it returns 400 as an invalid cursor, so the viewer must drop `page` whenever either changes.

Tabs left open overnight hit a second limit. A walk, meaning one pass through a transcript's pages, has cursors that expire 24 hours after its first page. An expired cursor returns 400 Bad Request, and the viewer must restart without `page`. The restarted walk reflects the current retention boundary, so the oldest messages may be gone.